Every Friday, Claude posts an inventory digest in a bakery chain's Slack channel, although the product line it covers was discontinued. The regional manager muted the channel to avoid it, and the person who set up the digest has moved to another team.

The digest is a Claude Tag routine, a scheduled or run-once task set up in a channel or direct message. There are two ways to delete it. An Owner of the Claude organization can delete a channel's routine from the **Scheduled work** tab. Alternatively, someone can ask Claude to delete the routine in the channel or direct message where it was set up, so the manager can simply ask in the inventory channel.

Deletion removes the routine and the sessions it ran. Pausing it on the **Scheduled work** tab, or disabling it from the channel, keeps it on record.